`phone:master`, described as "View and manage all sub accounts' Zoom Phone information", is a classic Zoom OAuth scope that includes device management. Its APIs include Add a device, List devices, Sync deskphones, List Smartphones and List updatable firmwares. It also covers firmware update rules, provision templates, and line key position and settings information. This grouping follows the `classic-scopes.md` reference in the Zoom plugin of Anthropic's knowledge-work-plugins repository.